Some Claude Enterprise organizations find that everyday controls follow department lines while one risk boundary fits inside no department. They keep department groups and add a dedicated group at the boundary, excluding its members from the broad group, since a member keeps any permission that any of their groups grants. This arrangement, where companies needing a risk boundary usually land, is the hybrid approach to groups.